**The `--effort ultracode` flag in Claude Code**

`--effort ultracode` starts a Claude Code session with ultracode on and the effort level set to `xhigh`. Ultracode is the setting under which Claude orchestrates dynamic workflows for substantive tasks.

```bash
claude --effort ultracode
```

Passing `effortLevel: "ultracode"` through the Agent SDK, such as in an `applyFlagSettings()` request, has the same two effects. Both forms require Claude Code v2.1.203 or later. Before v2.1.203, the flag printed `Unknown --effort value 'ultracode'` and the session started at the default effort.